**I thought every cluster on a Claude Enterprise MCP tunnel needed its own CA under "Your own CA". A colleague says they can share. Who's right?**

Your colleague is. A certificate authority (CA) that you already created for the "Your own CA" option can serve another install, as when several clusters share it, on two conditions: it's active on the tunnel, and setup hasn't refused it.

When both hold, skip creating a CA and skip adding one to the tunnel. Take the existing `ca.crt` and `ca.key`, set `caSecret: tunnel-ca` in the `certificates` block of `values.yaml`, and create the Secret:

```bash
kubectl -n mcp-tunnel create secret generic tunnel-ca \
  --from-file=ca.crt --from-file=ca.key
```

Afterward, delete the working copy of `ca.key` that you used.